Both kinds of workspace request, creating and changing, are refused by Anthropic when they break the rules that a Claude Platform organization has chosen for its new workspaces. If those rules require a customer-managed key, for example, an attempt to create a workspace that ignores the requirement doesn't go through. The rules come from **Policy for new workspaces**, part of the Enterprise Frontier Safeguards beta. Workspaces that were already there aren't modified when the policy is set.